**How do I move the Claude in Chrome extension to my other organization so it lines up with Claude Code? Anything I'd lose?**

Yes, you lose data: logging out of the extension wipes the shortcuts and scheduled tasks saved in it, and logging out is part of the switch. So exhaust the other connection fixes beforehand, such as restarting Chrome and Claude Code and running `/chrome` to reconnect.

If you still need to change it, run `/status` in Claude Code and note the `Organization` row. Open the extension's settings and log out. Log back in, and when you choose an organization, pick the one that `/status` displayed.